`SkillId` is an exported TypeScript union type in the example router for the `zoom-general` skill of the partner-built Zoom plugin (anthropics/knowledge-work-plugins on GitHub). It enumerates the 22 skill identifiers that the router can name when it chooses a primary skill or builds the list of chained skills for a developer query.

```ts
export type SkillId =
 | 'zoom-general'
 | 'zoom-rest-api'
 | 'zoom-mcp'
 | 'zoom-mcp/whiteboard'
 | 'zoom-webhooks'
 | 'zoom-websockets'
 | 'zoom-meeting-sdk'
 | 'zoom-meeting-sdk-web'
 | 'zoom-meeting-sdk-web-component-view'
 | 'zoom-video-sdk'
 | 'zoom-video-sdk-web'
 | 'zoom-apps-sdk'
 | 'zoom-rtms'
 | 'zoom-team-chat'
 | 'contact-center'
 | 'virtual-agent'
 | 'phone'
 | 'rivet-sdk'
 | 'probe-sdk'
 | 'zoom-ui-toolkit'
 | 'zoom-cobrowse-sdk'
 | 'zoom-oauth';
```